The Help Center and the Compliance API documentation are the two resources that Anthropic recommends to Claude customers getting started with security and compliance integrations. Customers who want to connect their Claude instance to a supported partner platform are told to visit the Help Center and to review the Compliance API documentation for Claude Enterprise and the Claude Platform.